**Putting a Managed Agents deployment on a weekday schedule**

*My deployment exists already, and I'd love for it to run by itself every weekday at 9 a.m. Pacific. What do I send, and is it different per cloud?*

Call the beta Update Deployment endpoint (`POST /v1/deployments/{deployment_id}`) with a `schedule` object of type `cron`:

```json
{
  "schedule": {
    "expression": "0 9 * * 1-5",
    "timezone": "America/Los_Angeles",
    "type": "cron"
  }
}
```

The cron expression `0 9 * * 1-5` means 9:00, Monday through Friday, in the given time zone. The same body works on Claude Platform on AWS and on Google Cloud (Anthropic managed). Sending `schedule` fully replaces any existing schedule. Omitting the field preserves the current one, and sending `null` clears it, reverting the deployment to manual-only.